An amateur football league generates a season of fixtures over many turns with Claude Opus 5.6. Its developer wants an occasional garbled tool call retried, persistent garbling to fail, and API failures left visible.

With `eager_input_streaming` tools, the Python SDK raises `ValueError` from the stream iterator when tool JSON is unparseable. A small counter bounds the retry:

```python
json_retries = 0
while True:
    try:
        with client.messages.stream(
            model="claude-opus-5-6", max_tokens=64000,
            tools=tools, messages=messages,
        ) as stream:
            for event in stream:
                ...
            response = stream.get_final_message()
        json_retries = 0
    except ValueError:
        json_retries += 1
        if json_retries > 2:
            raise
        continue
    # handle response
```

Resetting after each successful `get_final_message()` means only consecutive failures of a single turn count; the third in a row re-raises. API errors are not `ValueError`, so they pass through this handler and propagate.